**Q: I ran one analysis with the Claude Science plugin at the start of a long chat, then spent ages asking ordinary follow-up questions. I figure the whole conversation is now Claude Science spend?**

It isn't. Claude Science spend is decided reply by reply rather than for the whole chat. Replies that don't use the Claude Science plugin count as Chat or Cowork spend, even when they sit in the same chat as a reply that did use it.

In your case, the rest of the first reply, from when Claude used a plugin tool or skill, counts as Claude Science spend, and follow-ups that never touched the plugin don't. That first reply also counts as Chat or Cowork spend if it came before December 18, 2026, or if your organization has restrictions such as HIPAA or customer-managed encryption keys.